Claude Platform on AWS identifies the owner of a customer-managed encryption key (CMEK) through your AWS account. CMEK lets your own key wrap the data keys that Anthropic uses on stored data. The key policy on this product names the AWS account, taking the place of the Anthropic organization ID that ties a key to its organization on products such as Claude Platform and Claude Enterprise.